# How to split Claude Code's OpenTelemetry configuration between user and project settings

Claude Code works with the standard OpenTelemetry exporter variables, but it does not read all of them from every settings location. These steps place each one where it takes effect.

**1. Put export and destination at user level or above.** `CLAUDE_CODE_ENABLE_TELEMETRY` belongs in the shell, user settings, or managed settings. The same holds for variables that switch export on, pick where it goes, or capture content. Project and local settings are ignored for these, except for off values.

**2. Use the standard names.** Supported variables include `OTEL_METRICS_EXPORTER` and `OTEL_LOGS_EXPORTER`; the OTLP trio `OTEL_EXPORTER_OTLP_ENDPOINT`, `OTEL_EXPORTER_OTLP_PROTOCOL`, and `OTEL_EXPORTER_OTLP_HEADERS`; and `OTEL_METRIC_EXPORT_INTERVAL` and `OTEL_RESOURCE_ATTRIBUTES`. Signal-specific variants work too.

**3. Opt in to extra attributes.** The Claude Code version and the session entrypoint are left out of metric and event attributes by default. This `~/.claude/settings.json` sets a destination and adds both:

```json
{
  "env": {
    "OTEL_EXPORTER_OTLP_ENDPOINT": "<collector-endpoint>",
    "OTEL_METRICS_INCLUDE_VERSION": "true",
    "OTEL_METRICS_INCLUDE_ENTRYPOINT": "true"
  }
}
```

**4. Keep per-project details in the project.** `OTEL_RESOURCE_ATTRIBUTES` still applies from project and local settings, and so do the export interval, timeout, and compression variables:

```json
{
  "env": {
    "OTEL_RESOURCE_ATTRIBUTES": "<attributes>",
    "OTEL_METRIC_EXPORT_INTERVAL": "<interval>"
  }
}
```

**5. Decide whether those keys become metric labels.** By default, Claude Code attaches the keys in `OTEL_RESOURCE_ATTRIBUTES` to metric datapoint labels. To exclude them, set `OTEL_METRICS_INCLUDE_RESOURCE_ATTRIBUTES` to `false`.

**6. Relaunch `claude`.** OpenTelemetry monitoring reads its variables once at startup, so a running session keeps the earlier values.